`Tools`, `Name` and `DefaultConfig.PermissionPolicy` are spelled identically in the C# and Go SDKs for Claude Managed Agents (beta). `Tools` is the agent's tool configuration, `Name` is an MCP server's name, and `DefaultConfig.PermissionPolicy` sets a toolset's permission policy. The MCP fields diverge. C# has `McpServerName` and `McpServers`, while Go has `MCPServerName` and `MCPServers`. In either language, the server name field on an MCP toolset must match the `Name` of a server in the servers array.